A platform engineer at an insurance company already sends the firm's AI traffic through one central routing layer connected to its cloud provider. When the business asks for Claude inside its Microsoft apps, she wonders whether that setup can stay in place.

It can, because Claude for Microsoft 365 offers two ways to connect. Organizations can access all four add-ins (Excel, PowerPoint, Word and Outlook) with a Claude account. Alternatively, they can route traffic through an existing LLM gateway, the layer an organization uses to pass requests to large language models. Through that gateway, the traffic reaches Claude models running on Amazon Bedrock, Google Cloud's Vertex AI or Microsoft Foundry. The engineer picks the gateway route and directs it to whichever of those three her company uses.